Shahboz Ibragimov, a business development representative on Anthropic's Japan team, wrote in October 2026 that most of his workflows had been manual until earlier that year. By his account, each morning cost him a couple of hours of routing and qualifying leads, followed by writing emails in Japanese or English, and his CRM updates were often a day or more behind. When the article appeared, his agents, which run on Claude Managed Agents, prepared most of that work before his day started, and he reviewed it.